**Unexpected Claude Console charges after a login lapsed**

Leo, a freelance developer, normally uses Claude Code signed in with his claude.ai account. Months ago he also ran `ant auth login` on the same laptop. One week he notices usage on his Claude Console organization's bill from days when he thought he was working under his claude.ai login.

The cause can be a change of sign-in. When a claude.ai login ends, Claude Code can carry on with the sign-in from `ant auth login`, and that sign-in bills usage to the user's Claude Console organization.

Claude Code 2.1.319 (November 6, 2026) made this visible in two ways. It added a warning for the moment the claude.ai login ends and Claude Code continues on the other sign-in. It also added a startup line that names the billed Claude Console organization in a case where the `ant auth login` sign-in is used. Leo should watch for both.